The preview server vanished. In a digital-signage builder, Claude had requested commands that moved into a project folder, set a port variable and launched a local server. After a shell restart, the next command couldn't find any of it, and the developer filed a bug.

This is how restarts work with the Claude API's bash tool (`bash_20250124`). When Claude sends the input `{"restart": true}`, the application kills its shell process and starts another, and that restarted session begins clean. The previous working directory is gone, so are the environment variables, and so are any running processes, the preview server among them. Anything the signage project needs from those three categories has to be set up again in the new session, for example by changing directory, exporting the port and relaunching the server with fresh commands.